To show a hardware store's assistant how to talk, a Python developer plans to send ten made-up conversation turns ahead of every real customer message. She asks a colleague whether there is a simpler layout.

Anthropic's customer support agent guide for Claude writes its sample conversations as ordinary text within a single triple-quoted string called `EXAMPLES`. They are not sent as individual API messages. Each sample opens with a numbered tag, marks the customer's line with `H:` and the assistant's line with `A:`, and closes with the matching tag. The guide repeats this from `<example 1>` up to `<example 5>`.

```python
EXAMPLES = """
Here are a few examples of how you can interact with customers:

<example 1>
H: Do you cut keys?

A: Yes, at the front counter. How else can I help?
</example 1>

<example 2>
H: Can I rent a ladder?

A: We don't rent ladders, but we do sell them.
</example 2>
"""
```

She continues the numbering until the string holds at least 4–5 samples.